During a bucket replacement for Claude on Google Cloud's Agent Platform, the region applies its previous bucket for as long as the new one is `pending` or `failed`. The Claude API's beta Google-managed data controls identify the bucket currently applied by its Cloud Storage name, `bucket_name`, and by the decimal number of its Google Cloud project, the string `project_number`. The pair makes up `effective_bucket` in the region's storage status, which becomes `null` if no bucket is applied.